**Q: I run a platform team and we're adopting coding agents. What does Anthropic's Sachin Malhotra think teams like mine should take from his experience scaling test selection?**

His main lesson, stated in a September 2026 article, is to "always plan for the exponential." Malhotra scaled Anthropic's test impact analysis service, which selects the tests that run on each change. He considers the techniques he tried (bigger machines, parallelizing processes, restarting the service) common, and says the real point is that each bought a fraction of the time it did a year earlier. A complete redesign, he argues, also takes a fraction of the time and is much more sustainable now that writing code is no longer the bottleneck. He anticipates that horizontally scaled test selection architecture will become industry standard as teams running agents create more pull requests and more tests.